# Two setup questions for the Claude Code GitHub Action: which app, which credential

The Claude Code GitHub Action runs Claude Code inside GitHub Actions workflows. Setting it up involves picking a GitHub App and a way to authenticate with Claude.

**Why does the official app ask for more than the Action needs?**
The Claude GitHub App (github.com/apps/claude) serves all of Claude's GitHub integrations: the Action, Code Review, and auto-fix for pull requests in cloud sessions, among others. GitHub Apps have a single permission set spanning their features, so some of the requested permissions exist for features other than the Action.

**Can we approve only the permissions we want?**
No. GitHub offers no partial acceptance, and installing the app means taking the whole set.

**What if our organization requires only the permissions the Action uses?**
Create a custom GitHub App with three permissions: Contents, Issues, and Pull requests.

**What does a custom app leave out?**
It works for the Claude Code GitHub Action and nothing else. Code Review and web auto-fix continue to need the official app.

**Can the workflow use a Claude subscription in place of an API key?**
Yes, on Pro, Max, Ultra, Team, and Enterprise plans. Generate a token with `claude setup-token`, save it as a secret, and change one line:

```yaml
# API key
anthropic_api_key: ${{ secrets.ANTHROPIC_API_KEY }}
# Claude subscription
claude_code_oauth_token: ${{ secrets.CLAUDE_CODE_OAUTH_TOKEN }}
```

Avoid the OAuth token for a secret shared across repositories, because it is tied to the subscription of the person who generated it. A Claude Console API key that keeps working after its creator leaves, such as a service account key, fits that case.